**From `in_force` to `review_due` and back again**

An attestation keeps the same `attested_at` as your newest stored `attested` activity's `created_at`, but one day the Compliance API's Security posture endpoint reports it as `review_due`. Act then, with no activity needed, and stay quiet on later runs that repeat that state. Should it go back to `in_force` and later reach `review_due` again, act again. `check_passing` and `setting_changed` work the same way, as do `changed` and `renewed` activities: the attestation is not in effect, and the daily comparison's verdict is Expected.